**I assume opening a matter in the product-legal plugin doesn't clear conflicts for me, and closing one doesn't handle retention. Correct?**

Correct on both counts. The matter-workspace skill in Anthropic's claude-for-legal product-legal plugin lists these among the things it does not do. It does not run a conflicts check, because conflicts are the practitioner's or firm's job, and the intake interview for a new matter captures what the user declares. It does not enforce retention either. Closing a matter with `/product-legal:matter-workspace close <slug>` archives it by moving its folder to `matters/_archived/<slug>/`, and it does not delete anything. The skill treats retention policy as out of scope.